When Office is occupied with a recalculation, a large read or a big slide edit, other actions in the app can stall until it is free again. Office handles only one step at a time, and that shapes how Claude for M365 operates: Claude sends a step to the Office app and waits for Office to complete it.